**Briefing: what a finished `/math-proof:siege` run hands over**

The deliverable of the math-proof plugin's siege skill is DIR/proof.md in the run directory, and the skill wants it readable alone, since a referee cannot open the run's other files. After the finalize judge writes it, the session runs this check:

```
grep -noE 'r[0-9]+_q[0-9]+|round[0-9]+_q[0-9]+|extra_q[0-9]+|r3_verify|[A-Za-z0-9_]+\.answer\.md|[A-Za-z0-9_]*summary\.md|synthesis\.md|ledger\.md|notes\.md|index\.md' DIR/proof.md || true
```

No output means proof.md is clean. Matches trigger one more launch of the finalize judge, which must write out every argument in full within proof.md. The note "standalone-check: resent" goes into state.md, and the check is not repeated on the rewritten file.

The skill then tells Claude to update state.md to "phase: finished" and to reply with:

- the location of proof.md;
- how many rounds ran and why the loop ended, given as the script's verdict line;
- how many worker queries ran, how many were answered and how many ended partial;
- whether the goal, the claim the judge set as the run's target, was ever replaced or raised;
- the judge's Status paragraph, quoted from its finalize reply.

One more statement is required when DIR/result-so-far.md exists, the file written when a proved goal is raised to a more significant one. Claude is to tell the user that it contains the earlier result in the worker's own writing, that it was checked only as far as the goal-change line recorded, and that proof.md and its Status section supersede it.

The instruction for the reply closes with a limit on Claude's role: "Do not restate or assess the mathematics yourself."